Anthropic's fsi-strip-profile skill, from the investment-banking plugin in the anthropics/financial-services repository, builds company profile slides in three steps: clarify requirements, research and plan, then create the slides one by one. The first step has Claude ask the user two things: whether the profile should be single-slide or multi-slide (3-4 slides), and whether there are specific focus areas or topics to emphasize. Research begins only after the user confirms.